The server behind a wedding-speech coaching app makes three kinds of `POST` to `auth.claude.com`: starting an authorization, getting tokens, and revoking access. The developer wants one helper that proves the app's identity on all three.

Claude Platform OAuth applies JWT client authentication (RFC 7523) at the PAR (pushed authorization request), token, and revocation endpoints. The credential is a client assertion, a short-lived JWT that your identity provider signs and your back end sends to authenticate your OAuth app. The helper adds these parameters to each request body:

```
client_id=<your client ID>
client_assertion_type=urn:ietf:params:oauth:client-assertion-type:jwt-bearer
client_assertion=<JWT from your identity provider>
```

The assertion's `iss` is your identity provider's issuer, and its `aud` is your app's configured audience. A confidential client can send `client_secret` in place of the two assertion parameters. Claude Platform OAuth is a Beta Service, and these parameters can change.